Archera's connector for Claude lists several tools in addition to those for commitment plans. Seven concern cloud commitments, three concern the SKU catalog, and two stand apart from those groups:

```
commitments
commitments_metrics
commitments_summary
commitment_attributes
commitment_comparison
commitment_details
commitment_types

catalog_sku_attributes
catalog_sku_details
catalog_sku_offer_comparison

apply_exchange_recommendations
cost_explorer
```

The connector links Claude to a company's commitment portfolio across AWS, Azure and Google Cloud.